Outreach-composer, a skill in Anthropic's Small Business plugin, still works without a mail connector: it runs draft-only, and the owner can paste the copy anywhere. The skill is meant for any request where outreach copy to prospects or customers is the deliverable, even when that is one message. Its listed trigger phrasings include "write this cold email," "draft a follow-up," "I need a sequence for this list," "nudge the people who didn't reply," and "write it but don't make it sound like a robot."